How does your code know when an end customer's link to Anthropic's Verification Portal will stop working? The Claude API reports the time alongside the link, in the JSON that `POST /v1/user_profiles/{id}/action_urls` returns:

```json
{
  "type": "user_profile_action_url",
  "url": "https://portal.anthropic.com/enroll?enrollment_token=...",
  "expires_at": "2026-03-15T11:00:00Z"
}
```

In this example the link dies at 11:00 UTC on March 15, 2026, roughly an hour after it was made. That cutoff is `expires_at`. Treat the `url` value as opaque, neither picking it apart nor building your own, since the format isn't fixed.